An engineer building a literature review assistant on Claude Fable 5 uses a shared company harness, the code that drives the agent, which inserts a tokens-remaining figure into every turn. He cannot turn it off. During very long reviews, the model now and then offers to summarize and continue in a new session.

Claude Fable 5 occasionally behaves this way in very long sessions, most often when it is shown a remaining-token countdown. Hiding such context-budget counts is the preferred option, but when the harness must display them, a reassurance in the prompt helps:

```text
You have ample context remaining. Do not stop, summarize, or suggest a new session on account of context limits. Continue the work.
```

The wording names the unwanted moves directly (stopping, summarizing, proposing a new session) and tells the model to carry on with the review.